**Cache breakpoints do not manage a container**

Container state and cached prompt prefixes are independent of each other on the Claude API. A developer placing `cache_control` markers is deciding which part of the request prefix gets cached, and the state of a container is a separate matter from that decision. Likewise, a change that invalidates a cache level, such as toggling citations, is an event in the prompt cache. This independence is the caching consideration attached to Claude's code execution tool.